**Decision guide: what Claude should flag in an incident brief**

`/brief incident` is the mode of the `/brief` skill, in the legal plugin of Anthropic's knowledge-work-plugins repository, that produces a rapid briefing on a situation needing immediate legal attention. Several of the skill's instructions to Claude depend on a condition, and the questions below set each condition beside its action.

**Is there a litigation hold or a preservation obligation?** These are duties to keep material from being lost or destroyed. Claude is to flag any such hold or obligation immediately.

**Is a privilege marking appropriate?** Privilege considerations are to be noted. If it is appropriate, Claude marks the brief as attorney-client privileged / work product, so the marking is conditional and not automatic.

**Might the incident involve a data breach?** A possibility is enough to trigger this rule. Claude then flags the applicable notification deadlines, and the skill illustrates them with 72 hours for GDPR, the EU data protection regulation.

**Is the matter significant?** If so, the brief should recommend bringing in outside counsel.

**Does an item belong in the brief at all?** A general rule of the skill is that briefs are actionable, so each item needs either a clear next step or a clear reason for inclusion.

**Should a document be copied in?** Briefs are meant to be concise, and Claude is told to link to source materials and not to reproduce them in full.

The skill assists with legal workflows without providing legal advice, and its briefings call for review by qualified legal professionals before anyone relies on them.